**Annotated listing: resuming a paused turn that uses Skills (Python, Claude API)**

This listing adapts the capped resume pattern for a manual loop that uses code execution together with Skills. It assumes that `last_id` already holds the most recent `container.id` received and that `skills` is the agent's skills list. Place it directly after each request, ahead of any other `stop_reason` check.

```python
for _ in range(5):                                    # (a)
    if response.stop_reason != "pause_turn":
        break
    messages.append({"role": "assistant", "content": response.content})  # (b)
    response = client.messages.create(
        model="claude-opus-5-6",
        max_tokens=16000,
        messages=messages,
        tools=tools,
        container={"id": last_id, "skills": skills},  # (c)
    )
    if response.container:
        last_id = response.container.id               # (d)
if response.stop_reason == "pause_turn":              # (e)
    raise RuntimeError("giving up: turn still paused after 5 resumes")
```

(a) `pause_turn` signals that the server's sampling loop for server-side tools ran out of iterations. Five passes set an upper bound, which rules out endless resuming.

(b) The assistant message is the last thing added. No user message such as "Continue." follows it, because the trailing `server_tool_use` block is what the API detects in order to resume.

(c) Skills change the shape of the parameter to an object with `id` and `skills`. A loop without Skills passes the ID alone as `container`.

(d) The container is the sandbox in which code runs. One arrives with code execution, and that includes the dynamic filtering done by the web tools. From then on the latest ID belongs on every later request. A resumed turn that lacks it starts in a new container, and files written before the pause are lost.

(e) If the fifth resume is still paused, the code fails loudly.